**Q: After I retire the old MCP tunnel install in a certificate option switch, I should always revoke its CA, right?**

Only if nothing else uses that certificate authority (CA). On a Claude Enterprise MCP tunnel, revoking a CA that's still in use makes requests fail, so check first whether another install or host depends on it. The revocation is done by an Owner as part of removing the first install.

This rule is the same whether the first install is removed early, before the second is set up, or at the end of the change. In both cases, run the removal with the first install's own name and from its own directory, since the second install has a different name and directory.